A scheduler sees that a rush job does not fit and hopes the quoting assistant will rearrange next month's work to make room for it.

That falls outside the date check in the quote-build skill of Anthropic's Claude for Manufacturing plugin. The skill states that the check is not finite-capacity scheduling. Its scope is "a load check with its reasoning shown", which has three parts: the work this job adds, what is already committed on those work centres, and where it does not fit. A re-optimised shop calendar is explicitly not part of the output. The plugin's `daily-production-report` skill holds the same boundary for reschedule proposals, for the same reason: an optimal schedule from a language model would look plausible while quietly violating constraints. The scheduler gets a clear account of the conflict without a new calendar.